The effort setting barely moved Claude Fable 5.1 alone on Anthropic's internal defect-search benchmark, which ran on Claude Managed Agents: `low` scored 1.8 points of mean F1 below `high` (95% interval 0.8 to 2.8). Claude Opus 5.5 alone responded far more strongly, with 0.850 at `high`, 0.827 at `medium`, and 0.489 at `low`. Across the two models, Claude Fable 5.1 at `high` finished 2.0 points above Claude Opus 5.5 at `medium`, at $716 USD per run compared with $200 USD.